**Finding where a Claude Tag Bundle is attached**

To learn which Slack channels and workspaces have a given Claude Tag Bundle attached, request the Bundle's `targets` path. Ownership limits the answer: a channel or workspace appears only if the organization owns it, and an attachment to anything else has no Bundle Target, the object that stands for an attachment. Results are sorted by `created_at` with the newest at the top. The beta Claude Tag API names this endpoint List Bundle Targets.

```http
GET /v1/organizations/claude_tag/bundles/{bundle_id}/targets
```